Sessions that keep opening on Claude Code's built-in default, even though a Claude apps gateway policy sets `enforceAvailableModels: true`, can be the result of an `availableModels` list made up only of custom IDs from the `models` block, with no alias or built-in ID. To start sessions on `restricted-claude-opus-4-8`, for instance, the policy names that ID again under `model`, and setting `ANTHROPIC_DEFAULT_OPUS_MODEL` sends `opus` and Default to it too:

```yaml
cli:
  availableModels: [restricted-claude-opus-4-8]
  enforceAvailableModels: true
  model: restricted-claude-opus-4-8
  env:
    ANTHROPIC_DEFAULT_OPUS_MODEL: restricted-claude-opus-4-8
```